A product manager is studying whether users care which AI model sits behind a feature, or whether they leave that to the vendor. JetBrains' experience gives her one data point. Anthropic's customer case study says customer demand validated JetBrains' decision to choose Claude in Amazon Bedrock for its development tools. Vladislav Tankov, AI Director at JetBrains, described that demand this way: "Our customers actively requested Claude integration in our AI assistant—some contacted our technical leads directly through LinkedIn." In JetBrains' case, then, customers asked for a model by name, and some took the request straight to technical staff. The product manager should note the order of reasons: JetBrains selected Claude after evaluating multiple AI models, and the customer requests confirmed that choice.